At a holding company, one subsidiary has adopted Anthropic's safeguards program for its internal sales-forecasting agent. Its admin notices that activity is now being recorded and asks two things: can she switch that off, and are the sister companies recorded too?

The recording comes from the Compliance API, which turns on when the terms for Enterprise Frontier Safeguards (EFS, in beta) are accepted on Claude Models on Google Cloud (Anthropic managed). In a Claude Console organization that has EFS, she can't turn the Compliance API off herself.

As for the sister companies, sharing a parent organization doesn't carry it over. The Compliance API spreads neither to the parent nor to other organizations under that parent. A different link can matter, though: eligible organizations tied to the same Verification Portal profile do get it when the terms are accepted.